**One `params` value through the life of a conversation**

In Anthropic's beta Rust SDK, a `MessageCreateParams` value describes a Messages request, and a chat program can carry that value from turn to turn. It starts with a model, a list of messages and `max_tokens`. Optional fields follow as setters named after the field. A struct literal is not an alternative, since it fails to compile, and types with several required fields elsewhere in the crate use `builder()` and `build()`.

```rust
use anthropic::Client;
use anthropic::types::messages::{MessageCreateParams, MessageParam};

#[tokio::main]
async fn main() -> anthropic::Result<()> {
    let client = Client::from_env()?;
    let params = MessageCreateParams::new(
        "claude-opus-5-6",
        [MessageParam::user("Name three sorting algorithms.")],
        16000,
    )
    .system("Be brief.");

    let message = client.messages().create(&params).await?;
    println!("{}", message.text());
    Ok(())
}
```

The value grows once a reply arrives. `params.add_message(message).add_message(MessageParam::user("Which is stable?"))` records Claude's answer and then the follow-up question. The first `add_message` has preconditions: leave the reply out if it is empty, if it is a refusal, or if it was cut off in a tool call.

The grown value can also be measured. Converting it with `MessageCountTokensParams::from(&params)` yields the argument for the token-counting method, so the conversation never has to be rebuilt for counting:

```rust
client.messages().count_tokens(MessageCountTokensParams::from(&params))
```